**`scopes` in a `gcp_access_token` entry**

The `scopes` field belongs to a `gcp_access_token` entry in the secrets file of Claude Code's self-hosted Agent Proxy, the entry that adds a Google Cloud access token to sessions' requests. It limits the scopes that a request may ask for. To limit what a token can do, rely on the roles of the proxy's Google Cloud identity, not on `scopes`.

```yaml
gcp-access:
  identity: gcp_access_token
  allowed_hosts: [storage.googleapis.com, bigquery.googleapis.com]
  scopes: [https://www.googleapis.com/auth/cloud-platform]
```